**What connects to mcp.knock.app**

The address mcp.knock.app is the destination of an MCP connection that comes bundled with a notification-building plugin in the Claude plugin marketplace. On the claude.com listing, the entry reads "Connects to mcp.knock.app" and comes first among the included items, ahead of skills such as knock-cli and knock-setup. Both the connection and the plugin that contains it are named Knock.